**Signing in on a machine with no screen**

Ingrid, a computational biologist, connects over SSH to a Linux server in her lab. Her organization has staff reach Claude through its own gateway and sign in with its identity provider, the service that handles company logins. The server has no display, so she assumed she couldn't complete that sign-in there and has been running Claude Code only on her laptop.

Claude Code 2.1.335 (December 3, 2026) addressed her case. It added a way to finish signing in to an organization's gateway through its identity provider from the `/login` command, either over SSH or on Linux with no display.

On the server, Ingrid first checks the installed version:

```
claude --version
```

With 2.1.335 installed, she starts Claude Code in her SSH session and runs:

```
/login
```